An online game studio calls the Claude API from three places: chat moderation on GKE, patch-note drafting on Cloud Functions, and a nightly batch on a Compute Engine VM. The platform engineer plans to register Google with Anthropic three times, once per system.

One registration is enough. In Workload Identity Federation (WIF), which swaps Google-signed identity tokens for short-lived Claude API access tokens, a federation issuer identifies who signs the tokens. A single issuer with the URL `https://accounts.google.com` covers Cloud Run, GCE, Cloud Functions, App Engine, and GKE with Workload Identity.

The workloads are told apart with federation rules, which match token claims such as `sub` and `email` and point to an Anthropic service account. The studio therefore creates one issuer and adds rules for its workloads. The exception is a GKE pod using the cluster's own OIDC issuer, a different path with a cluster-specific issuer URL.